`computer_20250124` is a computer tool version that returns an error on Claude Haiku 5.5, a breaking change from Claude Haiku 4.5. Its replacement is `computer_toolset_20260801`. On Amazon Bedrock, `computer_20251124` works with Claude Haiku 5.5 as well. Separately, the browser use tool is a new capability of Claude Haiku 5.5 relative to Claude Haiku 4.5, and it requires no action from existing code.